**We cap all outbound API calls at 120 seconds. That should match the plugin marketplace validator's own limit, right?**

It matches too closely. A validation through the Claude Enterprise Plugins API, on either `validate_repository` or `validate_archive`, can run for up to 120 seconds. A client that gives up at that same mark may drop the request before the report arrives, so set the timeout for these two calls well over 120 seconds.

Waiting longer also gets you a useful answer for slow cases. When a validation does not complete within 120 seconds, the outcome is delivered in the report, which carries `manifest_error_code: "marketplace_validate_deadline_exceeded"`. Check for that code so you can tell an unfinished validation from a malformed `marketplace.json`.